certificate-maker is one of the two components included in the Certificate Maker plugin for Claude. Its description says to use it when someone wants a certificate, an award or a diploma to print. The request can be for a single one or for one per name on a list. Examples given in the description include an award for a sports team, a school class or a medal ceremony.